A customer accepts a quote, and the buyer at the shop then learns that the metal price behind it was pulled from an order placed eight months earlier. Nothing on the quote had said how old the figure was.

The quote-build skill in Anthropic's Claude for Manufacturing plugin guards against this by instructing Claude always to state the date of the material price used. Material markets move, so a quote built on a price as of eight months ago is a different number from one built last week. Where the price is volatile, Claude is told to say so and to add a validity caveat to the quote. The date sits alongside the price's basis; an actual purchase price, for instance, is cited with its PO number and date.